**What happens when several places define Claude Code permission rules**

Suppose you have rules in your user settings, your project has more, and you also pass `--disallowedTools` on the command line. Claude Code by default pools the rules from all settings levels and from command line arguments. Left out of the pool are allow rules still waiting on workspace trust, meaning you haven't yet accepted the trust dialog for the folder that supplies them. This combining behavior is the default under Claude Code's settings precedence.